**Two cost comparisons, side by side: "Tokenomics on AWS: Control and optimize your Claude spend"**

Anthropic and AWS have organized their technical webinar "Tokenomics on AWS: Control and optimize your Claude spend," set for October 21, 2026 (10:00–11:00 AM PT), around a pair of before-and-after cost comparisons. Both serve the same goal, optimizing the cost of Claude on AWS, but they involve different products and different work.

| | First comparison | Second comparison |
|---|---|---|
| Setting | Amazon Bedrock | The Claude API |
| What is examined | Claude Code, Claude Enterprise and Claude Desktop | An existing agent |
| Topics | Admin setup, spend controls and default model settings | Cost per completed task, and savings in the API application |
| Role of Claude Code | One of the three products being set up | The tool used to find and apply savings |

The first comparison is about configuration. Attendees are to learn how to set up admin and spend controls for the three products on Amazon Bedrock, and how to choose default models and settings that keep cost in check.

In the second comparison the work follows a sequence. Builders on the Claude API will see how to measure cost per completed task for an agent that they already have. Claude Code is then used to find savings and apply them in the API application. A second measurement follows, so that the results can be compared with the first.

Claude Code therefore appears on both sides of the session. It is a product whose controls and defaults are set up in the Amazon Bedrock comparison, and it is the means of finding savings in the Claude API comparison.